Tracing Voyage AI's latest text embedding models back one generation gives four pairs. The predecessor of `voyage-4-large` is `voyage-3-large`, that of `voyage-4` is `voyage-3.5`, that of `voyage-4-lite` is `voyage-3.5-lite`, and that of `voyage-code-4` is `voyage-code-3`. Those predecessors default to 1024-dimension embeddings, can also produce 256, 512, or 2048 dimensions, and each work with a 32,000-token context.